Session calls work fine for a developer building a podcast research assistant on Claude Managed Agents. Her raw HTTP client attaches the same opt-in value, `managed-agents-2026-04-01`, to every request. When she tries to start a job that reorganizes the assistant's memory from past transcripts, that value does not get her in.

The job is a dream, a research preview feature that produces a new memory store from an existing store and earlier sessions. The value she sends is a beta header, the mechanism that opens experimental features before they reach the standard API. Dream endpoints have their own: they require `dreaming-2026-04-21`, and `managed-agents-2026-04-01` alone doesn't grant access to dreams. The fix is to send `dreaming-2026-04-21` on her dream requests. She could also move to the Claude SDK, which sets the right header on each call.